Before filing a brief, a paralegal has to confirm that a quoted passage really appears in an opinion, see how later courts treated the case, and read up on the assigned judge. Two MCP connectors, which link Claude to outside systems, split this job. Descrybe gives Claude legal-research tools for working with primary law: it can search cases by concept or citation, check treatment status, find citing authorities, and verify quoted language. That handles the quotation and the treatment check. The Free Law Project connector links Claude to CourtListener's millions of US court opinions, PACER dockets, judge profiles, oral arguments, and citation data, which is where the judge profile comes from. Anthropic introduced both as public-service connectors in its "Claude for the legal industry" release.